A real-estate listing tool reuses an existing Java class for the data Claude extracts from agents' notes. The class's visibility doesn't match the need: `viewCount` is `public` but computed by the app, while `neighborhood` is `private` with no getter and should be filled in. Changing modifiers would break other code.

Two Jackson annotations solve this for structured outputs in the Claude Java SDK. By default the SDK puts `public` fields and getters into the JSON schema it derives and skips the rest. `@JsonIgnore` removes a `public` field or getter from the schema, and `@JsonProperty` brings a non-`public` one in.

```java
static class Listing {
    public String address;

    @JsonIgnore
    public int viewCount;

    @JsonProperty
    private String neighborhood;
}
```

The resulting schema has `address` and `neighborhood` and omits `viewCount`. At least one property must remain, because ignoring everything causes a validation error.